**What is the Shop plugin on the Claude marketplace, and what would I use it for?**

Shop is a plugin listed on the Claude marketplace at claude.com/marketplace/plugins/shop, under the tagline "All your favorite brands". It lets you search for products from inside Claude. You enter what you are shopping for, and it returns recommended products. The listing's own sample searches are gift ideas and snowproof boots, so a search can be an open-ended idea or a specific kind of item. According to the listing, the recommendations come from sellers of many sizes, ranging from local stores to the world's biggest brands.